**Why allowing `Bash` doesn't approve `rm -rf ~`**

A Claude Agent SDK app can set `allowed_tools=["Bash"]` in Python, or the matching `allowedTools` entry in TypeScript, and still find that a command like `rm -rf ~` isn't auto-approved. Some permission modes ask about such a command and others deny it. If it is sent to the `canUseTool` callback, the allow-or-deny decision falls to the app for each one. These commands are recognized critical-path removals, meaning `rm` and `rmdir` calls aimed at a critical path, and allow rules never cover them.